Before creating a pull request, not after, is the recommended time to run a multi-agent review. Once findings arrive, the advice is to address the high-priority ones ahead of lower-priority ones and then run the review again to confirm that they are resolved. A developer who already knows the concern can target specific review aspects. This guidance comes from the tips attached to `/pr-review-toolkit:review-pr`, the review command of the PR Review Toolkit plugin.